**Doing SEO work from inside the editor**

Finding broken links, improving a site's internal linking, grouping keywords by intent and tracking AI visibility can all be done from within the editor, according to one listing in the Claude plugin marketplace. The same listing adds content strategy planning, JSON-LD schema markup generation and audits of any website for both technical and on-page search engine optimization (SEO) issues. The plugin that makes these claims is SearchFit SEO, a free toolkit for Claude Code.